**How a one-character bug gets fixed over three responses**

"There's a syntax error in my primes.py file. Can you help me fix it?" In an example built on that prompt, `claude-opus-5-6` has the Claude API text editor tool and answers three times. The first response asks to look at the file, using the `view` command. Once the application has returned the contents, the second asks to correct the faulty line, using `str_replace`. After the application confirms the edit, the third contains only prose describing the missing colon, and it is marked `stop_reason: "end_turn"` where the earlier two were marked `"tool_use"`.